When the agent in a recipe-planning app pauses to ask whether it may use a tool, the cook should get a phone notification. The developer has been looping over open sessions to spot those pauses, and his setup checklist for a better approach has one blank line: which opt-in value the API expects.

The better approach is Claude Managed Agents webhooks, and the value is the beta header `managed-agents-2026-04-01`. It is required because webhooks are in beta on every model, on both the Claude API and Claude Platform on AWS. He subscribes an endpoint to `session.status_idled`, the event for an agent awaiting input such as a tool permission approval. The event holds an ID, not the full session, so his Python handler fetches it through the SDK's `beta` namespace. Here `event` is the verified payload and `notify_user` is his own function:

```python
if event.data.type == "session.status_idled":
    session = client.beta.sessions.retrieve(event.data.id)
    notify_user(session)
```